The division of labor in a Claude API agent has two sides. Claude emits tool calls, and the harness, which is the code the developer writes around Claude, handles them. Three things about the application are unknown to Claude: its security boundary, its approval policy, and its UX surface (the interface the user sees). What the harness can do about those concerns depends on the shape of the tool calls it receives from Claude.